To check network access in the claude-quickstarts `openshell/` demo, use a real session rather than `openshell sandbox exec`. A `curl` started through `exec` fails with `curl: (7) Failed to connect` even against an allowed route, which says nothing about what the agent can reach. The agent's shell descends from the worker process and is covered by the policy, while an `exec` command is not. Coverage follows process ancestry because the OpenShell network rule applies to one named binary and what it starts: `/usr/local/bin/ant`.